**Test plan: state boundaries in a Claude agent (Python SDK)**

Scope: an agent on `claude-opus-5-6` that has Anthropic's code execution tool (a sandboxed container) and a client-side shell tool that our application runs.

**Test 1: a file survives when the container is reused.**

```python
import anthropic

client = anthropic.Anthropic()
tools = [{"type": "code_execution_20250825", "name": "code_execution"}]

setup = client.messages.create(
    model="claude-opus-5-6",
    max_tokens=4096,
    messages=[{"role": "user", "content": "Save a random number to '/tmp/number.txt'"}],
    tools=tools,
)

check = client.messages.create(
    container=setup.container.id,
    model="claude-opus-5-6",
    max_tokens=4096,
    messages=[{"role": "user", "content": "Read '/tmp/number.txt' and double the number"}],
    tools=tools,
)
print(check.to_json())
```

Expected: `check` runs in the container that `setup` created and finds the file. An expired container, 30 days after creation, returns an error instead.

**Test 2: omitting `container`.** Expected: the request starts a new container, where the earlier file is absent.

**Test 3: crossing environments.** Write the file in the sandbox, then look for it with the shell tool. Expected: it is missing. Files, variables and state stay in the environment that produced them, so a value moves only when it is explicitly included in a later tool call.

**Test 4: tool choice.** With system prompt guidance on the two environments in place, ask for a pure calculation and then for a listing of the user's local directory. Pass if the first goes to `code_execution` and the second to the shell tool.

**Test 5: implicit sandbox.** Remove the code execution tool, keep the shell tool and add web search or web fetch. These tools enable code execution automatically, so two environments still exist and the system prompt guidance must remain.